**What is LunarCrush in the Claude marketplace, and how do I get it?**

LunarCrush is a plugin listed in the Claude marketplace on claude.com. Its listing sums up its purpose in one line: "Add real-time social media data to your searches." In other words, it brings current social media information into the searches you run.

To install it, open the LunarCrush page at https://claude.com/marketplace/plugins/lunarcrush and follow the "Add to Claude" link, which opens in a new tab.